**What drivers get flexed across bull, base and bear in the initiating-coverage skill, and am I stuck with that list?**

The template names four assumptions and leaves room for more. In the Scenarios tab described in Task 2 of the initiating-coverage skill (equity-research plugin, anthropics/financial-services), the assumptions table compares Bull, Base and Bear on revenue CAGR (compound annual growth rate) for 2025-2029, gross margin in 2029E, EBITDA margin in 2029E and CapEx as a percentage of revenue. A placeholder row invites other key assumptions.

```
Assumption                      Bull        Base        Bear
Revenue CAGR (2025-2029)        XX%         XX%         XX%
Gross Margin 2029E              XX%         XX%         XX%
EBITDA Margin 2029E             XX%         XX%         XX%
CapEx as % of Revenue           X%          X%          X%
[Add other key assumptions]
```